The List Skills endpoint, part of the Skills API on the Claude Platform, returns Agent Skills from both sources: the pre-built Anthropic Skills and the custom Skills that you have uploaded. Agent Skills are folders of instructions, scripts, and resources that extend Claude. The endpoint's `source` parameter filters the results according to where the Skills come from.